# Sandbox and permission messages in Claude Code

Claude Code controls commands through permission rules, which can deny a tool, and through a sandbox, the restricted environment in which commands run. Four messages from these mechanisms show how different the remedies can be.

The simplest is `Sandbox prompt closed`. The remedy is a retry: ask Claude to try the blocked action again.

On macOS, the sandbox's rules can run into operating system size limits. Claude Code then reports `too long for macOS, which limits their total size` or `one path in the sandbox's rules is longer than macOS accepts`. Follow the fix that the message gives. Shortening a path list and removing unused git worktrees (extra working directories attached to a repository) are examples of such fixes.

A cloud session can report `its settings require a command sandbox, and none is available there`. The message names a Linux computer, and the work happens on that machine. Set up the sandbox prerequisites there, then restart Claude Code on it.

The fourth message comes from a permission rule and shows that a rule written for one tool can reach another:

```text
Permission to use Monitor has been denied: it runs code as Bash does, and a rule denies Bash.
```

The Monitor tool executes code the way the Bash tool does, so a rule that denies Bash can block Monitor as well. When Monitor is refused with this text, the Bash deny rule is the cause to examine.